A credential from the session's organization, the organization that runs a Claude Managed Agents (beta) session, is not a valid replacement for another organization's key in a `limited` sandbox. That holds for both API keys and access tokens. When sandbox code calls the Claude API with such a credential, the agent's tool settings, approvals and budget do not govern the call. Move the call out of the sandbox and leave the swap undone.